A Jane Street researcher gave a personal estimate of productivity in Anthropic's case study on the trading firm's use of Claude. The researcher estimated completing about 50% more analysis than a year earlier. The number is one individual's estimate. Anthropic's case study summarized the effect as more studies, tested faster, as part of its account of higher research throughput at the firm.